`/v1/organizations/users` is the Claude Admin API path for organization members. `GET /v1/organizations/users` lists members or looks one up by email. The path `/v1/organizations/users/{user_id}` addresses a single member: `GET` reads them, `POST` changes their role and `DELETE` removes them. This Python SDK example lists a Claude Enterprise (claude.ai) organization's members, with the Admin API key in `ANTHROPIC_API_KEY`:

```python
client = anthropic.Anthropic()

users = client.organization.users.list(limit=20)

for user in users:
    print(f"{user.id}: {user.email} ({user.role})")
```